**Brand new admin here, staring at the role picker. Could someone give me a quick rundown of Claude Platform workspace roles?**

Five roles exist:

- **Workspace User:** uses the playground only.
- **Workspace Limited Developer:** creates and manages API keys and uses the API, with some limits in the Claude Console interface.
- **Workspace Developer:** creates and manages API keys and uses the API.
- **Workspace Admin:** manages workspace settings and members.
- **Workspace Billing:** views workspace billing information. It is inherited from the organization billing role and can't be assigned by hand.

Roles are set per workspace. The same member could be a Workspace Developer in your staging workspace and a Workspace User in production.